**Zoom analytics and reports: what scopes?**

Two are listed in the OAuth scopes reference of the Zoom plugin, the partner-built Claude plugin in the anthropics/knowledge-work-plugins repository. The scope `report:read` lets an app view reports and analytics, and `report:master` gives full report access.

Both are user scopes, meaning OAuth permissions limited to the current user's data. Each has an admin version that covers all users in the account: `report:read:admin` and `report:master:admin`. The reports table in that reference is shorter than the tables for meetings, users, recordings and webinars, which each list a read, a write and a master scope. For reports, it shows only the read and master levels.